A container that runs a customs-paperwork helper still carries an API key from an earlier prototype. The developer has since added federation settings for the service account that bills freight brokers, yet the Python code isn't authenticating through federation.

In Linked billing, in beta on the Claude API, SDK and CLI calls run as the operator service account, the developer's own account for requests that bill customers. They read its federation settings from environment variables, including `ANTHROPIC_IDENTITY_TOKEN_FILE`, which names the file that holds the federation JWT. `ANTHROPIC_API_KEY` and `ANTHROPIC_AUTH_TOKEN` each take priority over federation, so both must be unset where that code runs:

```bash
unset ANTHROPIC_API_KEY
unset ANTHROPIC_AUTH_TOKEN
```

With the federation settings in place, the Python SDK client is constructed with no arguments:

```python
import anthropic

client = anthropic.Anthropic()
```